**Q: My gateway returns `claude-sonnet-5-5` and `claude-sonnet-5`, but Claude Code's `/model` picker added a row only for the second. Bug?**

That's intended deduplication. A model found through gateway model discovery gets no row of its own when the picker already covers it. This happens in three cases: its ID exactly equals an existing row's ID, the two IDs are different spellings of one Fable version, or it names the model that a built-in alias resolves to at the moment. Yours is the third case. While the `sonnet` alias resolves to `claude-sonnet-5-5`, that discovered ID folds into the `sonnet` row, and only the alias row is shown. `claude-sonnet-5` isn't the alias's current target, so it's listed separately.